Sales reps use an account assistant on Claude Opus 5.5 that pulls its tools from a CRM connector. The connector periodically re-lists what it offers, sometimes adding a tool and sometimes changing the definition of one whose name stays the same. The app rebuilds `tools` each time, and earlier reasoning is lost or the request fails.

The set of `tools` is part of what preserved thinking verifies: on Claude Opus 5.5, each `thinking` block's `signature` records it, and the Claude API requires a match on replay. The beta `inline-tools-2026-09-15` gives an append-only form, one that changes nothing already sent, for three cases: tools learned mid-session, same-name tool changes and connectors that re-list. This assistant has all three.

Availability should be confirmed on the platform pages first. If the product can use the beta, it becomes one more scheme to measure.